A pull request at a meeting-summary app proposes a shortcut: loop over every customer record with a blank program standing and flag each one as qualifying. The reviewer blocks it.

The records are user profiles on Claude Platform, and the flag is the eligibility mark for Enterprise Frontier Safeguards (EFS). When a customer's status, `programs.efs`, is empty because they have no mark, the platform creates and marks their user profile only if it found that customer eligible. A blank status alone doesn't justify a mark.

The loop would also catch the user profile that stands for the whole application, and that profile must not be marked. Customers who apply to Anthropic directly have no mark either, and the marking step doesn't apply to them.

Before marking anyone, the revised code retrieves each profile with the `platform-efs-attestation-2026-11-05` beta and checks `policy_attestations` for an existing mark.